The insurance profile question appears in Pillar 1 (Risk calibration) of the in-house path of the litigation-legal `/cold-start-interview` skill, in anthropics/claude-for-legal. It captures the lines of coverage in force, listed as D&O (directors and officers), EPL (employment practices liability), Cyber and GL/E&O (general liability, errors and omissions). It also records the carriers, limits, retentions and tendering protocol.